A backend developer running a cloud Code session in Claude Desktop realizes that her last few instructions sent the conversation down the wrong path. Her workaround has been to abandon the session, open a fresh one and retype all the context.

Rewind fits better, since it takes the session back past those messages. Claude Desktop v1.30096.1 (2026-08-13) added Rewind to cloud sessions, with three ways to reach it:

- the message menu
- pressing Esc twice (Esc Esc)
- typing `/rewind`

She uses any of the three and continues in the same session. That release also fixed a related bug: messages that had been rewound away used to reappear when a rewound cloud or Remote Control session was reopened. Anyone who still sees discarded messages come back on reopening should check that the app is on 1.30096.1 or later.